Tobias, a graduate student who looks after his lab's analysis code, approves a labmate's change and sees a workflow start, finish and apparently do nothing. He wonders what woke it up.

His lab uses the pull request review crew from anthropics/claude-quickstarts, and what he saw is the recount job in `review.yml`. It runs on each review and on each edit of the pull request. In enforce mode it counts approvals again; otherwise it does nothing, and the lab is still in the default observe mode.

Two other jobs in `review.yml` have their own triggers. The dismiss job runs on a comment that starts with `/crew dismiss`, which a person with write access uses to set a finding aside, as in `/crew dismiss B2` followed by a reason. The queue job runs in a merge queue.